**Background command lifetime in Claude Code**

A background command in Claude Code is a shell command that runs as a background task while Claude keeps working. How long it lives depends on who started it. If a foreground subagent started it, the command stops when that subagent's run ends, and this holds whether the run finished, failed, or was interrupted. If the main conversation or a background subagent started it, the command outlasts a final response and runs until it exits, is stopped, or reaches its time limit. A subagent is an agent with its own context window that handles a task.